A Cowork member who can't select Always allow for a Microsoft 365 action such as sending email has two things to raise with a Team or Enterprise admin. If the action is among the Microsoft 365 connector's 11 limited write tools, the admin needs to have marked that specific tool Always allow. For any of the connector's write tools, Claude also requires an organization-wide switch that starts out off, named Allow "Always allow" for connector tools.